**Our auto-extend logic adds two cents to the previous limit whenever an agent session pauses on budget. It works sometimes and 400s other times. Why the flakiness?**

The previous limit is the wrong baseline. A Claude Managed Agents (beta) session usually pauses a fraction past its cap, because the model request that crossed the line runs to completion. If the overshoot is larger than your two cents, the new `max_list_cost` is still below what was consumed, and the update is rejected.

Start from the session's reported `usage.list_cost` and add a cent or more. The extra cent matters because the reported number is rounded, while the update check uses the exact cost, which can be slightly higher. For a session capped at `"200"` ($2) that reports `"204"`, send `"205"` or above.